# Code review: making WebFetch work in a Claude Code script

**Change under review.** The author added `docs.example.com` to the sandbox's `allowedDomains` list so this script could read the page with WebFetch, Claude Code's web lookup tool:

```bash
claude -p "Summarize the changelog at https://docs.example.com/changelog"
```

**Comment 1: wrong list.** The sandbox's `allowedDomains` doesn't approve WebFetch fetches. Interactive sessions that prompted before will go on prompting until there is a WebFetch allow rule.

**Comment 2: the script will be denied.** A `claude -p` run starts in Manual mode, as Agent SDK runs do, and a fetch that needs approval is denied there. Please add this to the settings file:

```json
{
  "permissions": {
    "allow": ["WebFetch(domain:docs.example.com)"]
  }
}
```

**Comment 3: on starting in auto mode instead.** That is the other supported fix. In auto mode a classifier reviews the fetch and can block it with no prompt, and the remedy for such a block is again an allow rule. Someone at a terminal has one more route after a classifier block: open `/permissions`, go to the **Recently blocked** tab and approve the fetch so Claude can retry.

**Comment 4: check organization policy.** If our organization sets `allowManagedPermissionRulesOnly`, Claude Code will ignore a rule in your own settings file for `WebFetch` calls. In that case, ask the administrator to add it to managed settings. Managed settings are also where the rule belongs if it should apply to everyone in the organization.

**Verdict.** Changes requested: add the WebFetch allow rule.